**The three MCP message patterns**

Message patterns in the Model Context Protocol (MCP), specification 2026-07-28, define how clients and servers interact. There are three. In Request and Response, the client sends a request and the server responds with a result or an error. In Multi Round-Trip Requests (MRTR), the server requires additional client input, for example elicitation, to complete a request. In Subscribe and Notify, the client subscribes to a stream of notifications from the server, which are sent as they occur. All MCP implementations MUST support the message patterns.